**Flashcards: tool types, limits and headers for Claude's code execution tool**

Each card concerns the code execution tool, which lets Claude run commands in a sandboxed container through the Claude API. Programmatic tool calling means that code inside the sandbox calls the request's other tools.

**Front:** Which current type covers only Bash commands and file operations?
**Back:** `code_execution_20250825`, the base on which the two later types build.

**Front:** Name the two additions in `code_execution_20260120`.
**Back:** REPL state persistence and programmatic tool calling from within the sandbox. Claude Haiku 4.5 gets neither.

**Front:** Does `code_execution_20260521` run on a newer runtime?
**Back:** No. It shares the runtime of `code_execution_20260120`, and only the tool description differs.

**Front:** What does that changed description tell Claude, and why does it matter?
**Back:** It states that every Python cell in programmatic tool calling is limited to 90 seconds of wall-clock time. With that information, Claude can budget cells that run long.

**Front:** One Python cell overruns 90 seconds. What comes back?
**Back:** An ordinary code execution result. Its `return_code` is non-zero, and its output carries a `detection_timeout` status message.

**Front:** When does `execution_time_exceeded` appear?
**Back:** The API returns this error code when an entire tool call runs past the maximum execution time. It is separate from the per-cell limit.

**Front:** Which `anthropic-beta` header do the three types need?
**Back:** None. The tool's status is stable, and `code_execution_20250825`, `code_execution_20260120` and `code_execution_20260521` all work without one.

**Front:** Must an application stop sending a legacy code execution beta header?
**Back:** No. Those headers are still valid opt-ins.